**Telling careful policy reading from keyword matching**

To check whether a policy-grounded support bot really reads its documents or only matches keywords, the test question should have two properties. It should draw on more than one policy section, and it should include a complication, for instance a return requested after the window or a product purchased on sale. Claude set out these criteria in its `<planning>` text, the reasoning written before test values, in the example output of the Claude Cookbook recipe "Generate synthetic test data for your prompt template" (August 2024, Python, `claude-sonnet-5-5`). It called the complication a "wrinkle."